# Telling apart two 400 errors from engagement and adoption requests

A 400 response from the Claude Enterprise Analytics API can mean "try later" or "fix the request". Two cases that look alike in a log need opposite handling.

## The date is not ready

The engagement and adoption endpoints (user activity, summaries, projects, skills, connectors) serve one snapshot per day. Tuesday's snapshot typically appears around 13:00–13:30 UTC on Wednesday, and earlier that Wednesday the latest day on offer is usually Monday. Asking for a day that has not arrived returns a 400 error that names the most recent available day.

*Handling:* use the named day and retry later. The error is more dependable than a fixed schedule, since freshness varies by query and upstream pipelines can be delayed. When data is still missing well beyond the 1-day lag, the usual cause is a pipeline failure at Anthropic, so contact support if it persists. Waiting does not help for dates before January 1, 2026, which the API does not cover.

## The project ID is the wrong kind

User activity can be filtered by project, but only with classic project IDs. An ID starting with `chan_` triggers a 400 error, and a retry will not clear it.

*Handling:* check the prefix. Classic IDs begin with `claude_proj_`. IDs beginning with `chan_` belong to the new projects experience and go to the `project_id` filter of `/v1/organizations/analytics/projects`, which takes only such IDs and uses the same query parameters as the classic project usage endpoint. Its rows report `distinct_session_count` in place of `distinct_conversation_count`. They add `project_status` (`active`, `archived`, or `null` when deleted), and `project_name` is `null` if the project is private, deleted, or unnamed.